**Q: My understanding is that Anthropic refetches a federation issuer's signing keys by itself, and that the Claude platform API has some object reporting how that's going. Is that correct?**

That's correct. Anthropic periodically fetches the issuer's signing keys in the background, a process called automatic JWKS polling. In the Claude platform's beta organization API, the object that describes it is `BetaFederationIssuerPollStatus`, defined as the "Status of automatic JWKS polling for a federation issuer."

Its fields summarize the most recent fetches. That summary exists so that the health of the JWKS endpoint, from which the signing keys are polled, can be monitored.